**Changing an LLM prompt without redeploying the service**

A product manager wants more API-related support tickets routed to the platform team, which means editing the routing prompt. If that prompt sits in the codebase, the edit goes through a PR, CI and deployment, and undoing it costs the same again. The feature that removes those steps is the server-side prompt storage in Claude Managed Agents. The prompt is kept with the agent on the server as immutable versions, so neither the edit nor the revert requires rebuilding or deploying the service. To undo a bad change, callers are pointed back at the older version.